Reprise, a Claude marketplace plugin for product tours and live sales demos, names two ways to use the demos it builds. Its listing says a demo can be run live on a call. It also says a demo can be shared externally, in which case it comes with an AI-powered avatar tour guide.